For a business-school seminar on technology adoption, a student has to explain why a large international company trusted one AI offering enough to build it into its staff's work. She picks Thomson Reuters and looks for an executive's stated reasons.

Joel Hron, the company's CTO, gave them in a Q&A with Anthropic. He said Thomson Reuters has been a strong believer in Claude Enterprise because "It gives us the security posture, administrative controls, and reliability you need in a global enterprise environment." Later in the interview, discussing trust, he added that Claude Enterprise gave the company confidence in areas like data isolation, security controls and administrative oversight. These are Hron's own assessments as a customer, and they explain why he saw Cowork, Anthropic's tool for letting Claude complete tasks on local files, as a natural extension of that investment.